Two prompts in the Claude Console can carry different temperature settings simply because of when they were created. One saved before February 24, 2025 was not altered by that day's update, while one created afterward started at 1 in place of the earlier 0. The setting that changed was the Console's default temperature for new prompts, which Anthropic aligned with the Claude API's default temperature.